The Fast Decision Tree in the Meeting SDK Web runbook of the Zoom plugin for Claude has a branch for an interface that appears but cannot enter the meeting: "UI loads but cannot join -> wrong role/ZAK/password field or invalid meeting data." The role, the ZAK (the credential used for host start flows) and the password field are the values to inspect, together with the validity of the meeting data itself.